A voice-ordering kiosk for a café chain wants Claude to start replying without reasoning first. On Claude Sonnet 5 the developer achieved this with `thinking: {"type": "disabled"}`, and she is now moving the kiosk to Claude Sonnet 5.5.

That line is one of the places where code written for Claude Sonnet 5 can break on Claude Sonnet 5.5 (`claude-sonnet-5-5`). To turn off up-front thinking on the newer model, the request sends `between_tools` in place of `"disabled"`:

```json
{"thinking": {"type": "between_tools"}}
```

A condition comes with it: on Claude Sonnet 5.5 this setting is for `high` effort or below, where effort is the level set through the effort parameter. The kiosk's migration therefore has two steps. Replace the `"disabled"` type with `"between_tools"`, and confirm that those requests don't ask for an effort level above `high`.